**Q: In the road trip planner app, the session only gets created when I send my first message, correct?**

It happens earlier than that. Start Anthropic's road trip planner quickstart with this command and open <http://localhost:3000>:

```bash
npm run dev
```

The page creates a Claude Managed Agents session as it loads, one per browser, and tracks it with the cookie `roadtrip_planner_session_id`. Creating the session on load rather than on the first message means the sandbox is already warm by the time you ask your first question.